**Attachment ID prefixes, quick reference?**

*Reading logs from a Compliance API export of project attachments. Which prefix is which?*

Three prefixes appear on project attachments for Claude Enterprise organizations:

- `claude_file_` marks a `project_file`, meaning an upload such as a PDF, image, or spreadsheet.
- `claude_proj_file_` marks a `project_file` in the new projects experience, where Claude runs a project's work in remote sessions.
- `claude_proj_doc_` marks a `project_doc`, a plain-text document.

The first two are the same attachment type and both use Download file content, while the third uses Get project document content. In code, branch on each entry's `type` field to choose the endpoint.